The PDF.net plugin for Claude connects directly to the user's pdf.net library, which is the set of files the user keeps in pdf.net. According to its Claude marketplace listing, the direct connection means "no re-uploading every time." The listing also says that the library stays connected, so files are "one message away" for a user chatting with Claude.